How long should a bike-share support bot pause when its request to renew a city operator's Claude credentials is turned away as too busy? Its developer has hard-coded two seconds.

The bot uses Linked billing in Claude Platform OAuth (a Beta Service), where `auth.claude.com` issues new tokens in exchange for a customer's refresh token. After a `429` or a `503` refusal, nothing was revoked, and the bot should wait at least as long as the `retry-after` header says before resending. If a `429` has no `retry-after` header, it should back off first.

A `503` counts as a refusal only when it has both marks: a `retry-after` header and `"type": "error"` at the top level of the body. A `503` missing either one is handled as any other `5xx`. That refresh might have worked, so the bot sends it once more right away instead of pausing.